**An error result replaced a tool call in a Managed Agents session**

Running out of credits or reaching a spend limit can stop a tool call in Claude Managed Agents (beta) even though the call was never judged dangerous. The server may reach no judgement and not hold the invocation for approval, which it reports with `reason_code` "indeterminate". A call that it does judge dangerous gets "high_risk". Either way the tool does not run and an error tool result takes its place. Both outcomes appear in the tool use event's `evaluation` as a judgement of type `deny` under the `auto` permission policy.